**Q: I'm an accountant, not a trader. My understanding is that the Summ connector is meant for my client work too. Is that so?**

Yes, according to its Claude marketplace listing. The listing says the Summ connector is built for people with messy crypto portfolios, which it describes as years of history, multiple exchanges and DeFi activity across several chains. It then calls the connector "equally useful for accountants reconciling a client's data before lodgement." The connector links an AI assistant to an account with Summ, a crypto tax reporting service, so that transactions, reconciliation issues and tax reports can be worked through in plain language.